**Building an audio device picker with the Zoom Video SDK for Web**

An audio device picker lists the devices, marks the one in use and changes the selection. For input, the `Stream` media object of the Zoom Video SDK for Web supplies the `MediaDevice[]` list through `getMicList()`, the active ID string through `getActiveMicrophone()`, and the change through `switchMicrophone(micId)`. Output follows the same pattern under different names: `getSpeakerList()` for the list, `getActiveSpeaker()` for the ID string, and `switchSpeaker(speakerId)` for the change.

```typescript
const activeMic = stream.getActiveMicrophone();  // string
const activeSpeaker = stream.getActiveSpeaker(); // string
```